**List Compliance Role Permissions (Claude Compliance API)**

List Compliance Role Permissions is a GET endpoint of the Claude Compliance API that lists the permissions of a given role in an organization. The organization is identified by `org_uuid` and the role by `role_id`, and the path finishes with the segment `permissions`:

```
GET /v1/compliance/organizations/{org_uuid}/roles/{role_id}/permissions
```

It extends the path of Get Compliance Role, `/v1/compliance/organizations/{org_uuid}/roles/{role_id}`, by that one final segment.